Consider four clusters that all need the Claude API through Workload Identity Federation (WIF): one on k3s, one on GKE, one running SPIRE, and one at a managed provider other than AWS, Google Cloud or Azure. For k3s, as for kubeadm, OpenShift and on-premise distributions, the cluster API server issues the tokens. GKE, like EKS and AKS, has a provider-managed URL. With SPIRE, the SPIRE OIDC Discovery Provider fills the role. The fourth goes by whatever URL it reports. Each cluster's answer is what gets registered as its federation issuer.